**Finding Claude Code's home folder on a Windows machine**

A Windows user looking for their personal Claude Code settings, such as theme or default model, should open `%USERPROFILE%\.claude`. This is the folder that Claude Code paths refer to as `~/.claude`, so any path starting with `~/.claude/` translates to it on Windows. Don't confuse it with a bare `.claude`, which means the `.claude` folder inside a project rather than the one in your home directory.